`autoUpdaterIdleRestartHours` (since version 18.57950.0) limits how long a Claude window in front can hold back a downloaded update on an idle device in Claude Desktop on 3P (third-party deployments). For this key, idle means 10 minutes without input, even if someone is reading or presenting. A notification comes one minute before the restart. Input, device tasks and unsaved work postpone the restart.